A language-tutoring company routes its self-hosted agent server's traffic through its own proxy. A developer sees session, agent and environment IDs in the proxy's request log and searches for a switch to remove them at the server.

Self-hosted Claude Managed Agents has no setting that turns these headers off. With the Claude API as the inference provider (the service that answers model calls), the server sends up to three on each model call: `anthropic-managed-agents-session-id`, `anthropic-managed-agents-agent-id` and `anthropic-managed-agents-environment-id`. If `ANTHROPIC_BASE_URL` names a proxy or a gateway, the headers go there, which is why her proxy sees them.

The headers let Anthropic attribute usage to a session, an agent, or an environment. Each ID is generated by her server and holds no name and no content, so an agent's name or a lesson's text isn't in it. An ID does encode the time when the server created it.